Ramp serves two roles in the cash-flow-snapshot skill of Anthropic's small-business plugin. It supplies card spend that hasn't hit the books yet, which the skill describes as "the most common reason a forecast is quietly optimistic". It also supplies real business and treasury account balances with history. When the owner banks with Ramp, those balances give a sourced opening balance rather than a number the owner had to remember.